Priya maintains a scheduling product that calls Claude on behalf of several client companies. One morning, every request for a single dental chain fails with HTTP 402, while traffic for the other clients goes through normally.

Her calls use the Claude Messages API (`POST /v1/messages`) and name each client's user profile in the `anthropic-user-profile-id` header, which attributes a request to a party other than the caller's own organization. In the response body, `error.details.error_code` reads `linked_organization_billing_unavailable`.

That code means Anthropic cannot currently bill the organization linked to the request's user profile, and the reason lies with that organization's own account. The response does not say what the reason is, so Priya can't learn it from her logs. She passes the matter to the dental chain, since the problem is in its account.